While reviewing a junior colleague's join code for a Windows desktop meeting app, a tech lead sees that the team holds a credential other than the one recommended for bots. She needs to confirm which field it belongs in.

The zoom-meeting-sdk-windows skill, from the partner-built Zoom plugin in the anthropics/knowledge-work-plugins repository, maps each token to its place in JoinParam for the Zoom Meeting SDK for Windows. The ZAK token, whose name stands for Zoom Access Key, is passed as `userZAK`. The On Behalf Token, which the skill describes as meant for specific use cases, is passed as `onBehalfToken`.

These are two of the three options that the skill lists for a rule beginning March 2, 2026, under which apps joining meetings outside their account must be authorized. The third is the App Privilege Token (OBF), passed as `app_privilege_token`.